Sam tracks outstanding invitations to his agency's Claude Console organization in a spreadsheet. One new hire says a month-old link is useless, and another candidate declined the job last week but still has an open invitation.

The Admin API already holds this information. Organization invites expire after 21 days, which explains the month-old link. In the Python SDK (`anthropic>=1.1.0`), `invites.list()` returns every invite in the organization with its status, along with email, role and send date:

```python
import anthropic

client = anthropic.Anthropic(profile="admin")
for inv in client.beta.organization.invites.list(limit=100):
    print(inv.email, inv.role, inv.status, f"sent {inv.invited_at:%Y-%m-%d}")
```

For the candidate who declined, Sam revokes the pending invite with `client.beta.organization.invites.delete()`. These calls need an admin-capable credential, such as an `org:admin` OAuth token or an Admin API key. A key scoped to a single workspace won't work.